**Continuing a desk session from the sofa**

Felix has a Claude Code session running on his workstation, where his game project and its large asset folder live. He wants to step away and keep directing the work from his phone without moving the project elsewhere.

Remote Control does this. It lets you continue a local Claude Code session from your phone or browser via claude.ai. Code execution and files stay on your machine, and only the interface is remote. When Felix sends an instruction from his phone, the commands still run on the workstation against the files stored there.

A cloud session is a different thing, and the two are easy to confuse. A cloud session runs in a cloud sandbox, not on your own machine. Since Felix wants to carry on with the session already open on his workstation, Remote Control is the match.